A skill that consumes a connector's data has to know where the connector stops, so that it can request the rest from somewhere else. Anything time-sensitive also depends on whether the data arrives in real time, by polling at an interval, or on an export cadence. Both points are therefore written down when a new connector is registered, with the limits given equal weight to the capabilities. The practice is laid out in the custom-connector skill of Claude for Manufacturing, a plugin in Anthropic's claude-plugins-official repository.